Impersonation, lost credentials and revived access are identity risks to check before returning self-hosted Claude Managed Agents to its earlier release. The last two can affect deployments with workload authorization grants, which have dedicated rollback rules to read before you go on. Impersonation, where one user might pass as someone else, comes from starting the old release with stale sign-in issuers. Prevent it by copying the current value of `auth.issuers` into the old release's configuration.